**Returning before the job is done feels wrong to me. Shouldn't my remote MCP tool hold off until it has a complete result for the Claude app?**

Not when the job is long. The Claude app limits a tool call to a remote MCP server to four minutes in total on the web and desktop. A tool that holds out for a complete result on longer work times out, and progress updates aren't enough to prevent that.

Make the tool stop before four minutes are up and return a result, even though work remains. A tool installing software on 12 tablets at about a minute each might return after three of them. That result should tell Claude what's left, and the tool should skip the finished tablets when Claude calls it again.